Pricing, a page in the about-claude area of Claude Platform, holds the complete price list for Claude models. Open it at https://platform.claude.com/docs/en/about-claude/pricing. Base prices are quoted per million tokens (MTok), with separate input and output figures, and they vary across the lineup: Claude Sonnet 5.5 costs $2 for input and $10 for output, while Claude Fable 5.2 costs $8 and $40. A model overview gives only a summary of rates, and the Pricing page supplies the full list.